**How to attribute requests to users behind your own relay**

This guide covers Claude for Foundation Models, the beta Swift package that connects Claude to Apple's `LanguageModelSession` on the OS 27 betas. It assumes that your app makes requests on behalf of its users and that you operate a backend.

1. **Route traffic through the backend.** The `.proxied` auth mode sends requests to a relay, which is your server at `baseURL`. The relay attaches the credential itself, so the app ships without a key. Whatever you put in `headers` accompanies every request and lets the relay decide whether the caller is allowed. An empty dictionary, `[:]`, suits a relay that needs no headers.

```swift
ClaudeLanguageModel(
  name: .sonnet5,
  auth: .proxied(headers: ["X-App-Token": "..."]),
  baseURL: URL(string: "https://api.yourapp.com/claude")!
)
```

2. **Create one profile per user.** On the backend, call the API's user profiles endpoints at `/v1/user_profiles`, save the profile's ID with the user, and hand that ID to the app.

3. **Pass the ID when building the model.** The `userProfileID:` argument takes it:

```swift
ClaudeLanguageModel(name: .opus5_5, auth: auth, userProfileID: profileID)
```

4. **Forward both headers in the relay.** Once the ID is set, each request carries it in the `anthropic-user-profile-id` header, together with the `user-profiles-2026-08-18` beta. Under `.proxied`, the relay has to pass both headers along.

5. **Use only IDs that exist.** The API validates the profile ID, and a request with an unknown ID fails.